Salesforce will not accept an activity that names both a Lead and an Opportunity. So when a call, email or meeting involves someone who is still an unconverted lead, the deal link has to be left off. The activity carries the lead's `Id` in `WhoId` and leaves `WhatId` empty, the match is described as a lead, and the owner hears that the deal is unset until conversion attaches it. Anthropic's small-business plugin sets this rule in its `crm-autopilot` skill.